Matching a dashboard to a brand's colors, or giving it a different look altogether, is done by asking. A user can name a particular color scheme, or request one of two styles, "dark mode" or "presentation mode". These options are listed in the tips for `/build-dashboard`, the command in Anthropic's data plugin (knowledge-work-plugins repository) that generates self-contained HTML dashboards.